**We're choosing between the two Microsoft Foundry hosting options for a Claude tool-using agent. Does the choice change which models can think between tool calls?**

Yes. For interleaved thinking, where Claude reasons after a tool returns and before it acts again, Microsoft Foundry (hosted on Azure) lists fewer Messages API models than Microsoft Foundry (hosted on Anthropic). Among models available without a beta, these appear only on the Anthropic-hosted list:

- Claude Fable 5.2, Claude Fable 5.1 and Claude Fable 5
- Claude Mythos 5.2, Claude Mythos 5.1 and Claude Mythos 5
- Claude Opus 5.6, Claude Opus 4.7 and Claude Opus 4.6
- Claude Sonnet 4.6

Both options list Claude Opus 5.5, Claude Opus 5, Claude Opus 4.8, Claude Sonnet 5.6, Claude Sonnet 5.5, Claude Sonnet 5 and Claude Haiku 5.5.